**Q: An example that calls `handle_item` never checks the work item's type. Can my container dispatcher for self-hosted Managed Agents skip that check too?**

No. The example gets away with it because `handle_item`, the Python SDK worker method that services one claimed item, performs the check itself and ignores non-session items. An orchestrator that takes items from the mid-level poller and launches containers on its own has to skip anything where `work.data.type != "session"`:

```python
async for work in client.beta.environments.work.poller(
    environment_id=environment_id,
    environment_key=environment_key,
    auto_stop=False,
):
    if work.data.type != "session":
        continue
    await start_container(work)  # your own launch function
```

A loop that passes each claimed item straight to `handle_item()` needs no filter. A loop that dispatches containers does.